Recognizing that a case is hard takes judgment, and a cheaper model that needs help is short of exactly that. Relying on it to notice its own difficult cases is therefore a weak trigger for escalating to a stronger model. An inexpensive indicator, such as a claim's payout crossing a threshold or its fraud score falling in a certain band, makes a better gate. Having such a signal is the condition under which the Claude API's beta advisor tool performs best.